To receive a Claude reply in Java as a sequence of events, build a `MessageCreateParams`, open the response with try-with-resources, and read from its `stream()` method. What comes back has the type `StreamResponse<RawMessageStreamEvent>`, and the Claude Java SDK method that produces it is `createStreaming`, reached through `client.messages()`.

```java
MessageCreateParams params = MessageCreateParams.builder()
    .model("claude-opus-5-6")
    .maxTokens(64000L)
    .addUserMessage("Write a haiku")
    .build();

MessageAccumulator accumulator = MessageAccumulator.create(); // collects the events
try (StreamResponse<RawMessageStreamEvent> streamResponse = client.messages().createStreaming(params)) {
    streamResponse.stream().forEach(accumulator::accumulate);
}
```